TTFT, TTLT, and OTPS are the three latency measures in the Claude Cookbook notebook "Latency Optimization on the Claude API". Time to first token (TTFT) is how long it takes to see any response from the model. Time to last token (TTLT) is how long it takes to receive the entire final response. Output tokens per second (OTPS) is the rate at which the response is generated between those two points. The notebook covers levers for improving all three on the Claude API.